**Q: Do I need a separate pricing row in Claude Code for every dated snapshot of Sonnet 4.6, plus more for its Bedrock and Foundry IDs?**

One row covers them. In the managed `modelPricing` setting, Claude Code looks at the key of each `overrides` row to decide where it applies. If the key is an ID that Claude Code itself uses for a built-in model, the row applies to every dated snapshot ID and every provider-specific ID of that model.

That key can be the model's own ID, such as `claude-sonnet-4-6`, or its Amazon Bedrock, Google Cloud's Agent Platform, or Microsoft Foundry ID. One exception applies: if another of your keys matches a model ID exactly, Claude Code uses that exact match. `modelPricing` requires Claude Code v2.1.242 or later.